**How do I flip between my work Claude and my own Claude? Same email for both. And how do I tell which one I'm in?**

Click your initials or name in the lower left corner of the Claude screen. When a personal account and a Team or Enterprise organization account share one email address, that menu is where you switch between them. A blue checkmark marks the account you're currently using. Click the other account to switch to it, and you'll see that account's own chats and projects, which are separate from the ones in the account you just left. If a chat seems to be missing, look at where the blue checkmark is first, because you may be in the other account.